The "Custom" role on Claude Enterprise plans can be the target of a group mapping, so an Identity Provider (IdP) group can be mapped to it when group mappings are enabled. Members who receive this role have no default permissions. Their access is determined entirely by the custom roles assigned to their groups in Claude. The Team plan and Claude Console do not list Custom among their roles.